To connect a customized plugin to the tools an organization actually uses, Claude is instructed to look each identified or changed tool up in the MCP registry, offer a connector where none is connected, and then update the plugin's MCP config file. The two calls involved are these:

```
search_mcp_registry(keywords=[...])
suggest_connectors(directoryUuids=["chosen-uuid"])
```

Keywords come from the category mapping in `references/mcp-servers.md`, or the tool's name serves when it is known. The second call is made only for unconnected tools, and the user finishes the auth. These steps run once customization items are resolved and form Phase 4 of Anthropic's cowork-plugin-customizer skill.